**Which events besides permission waits notify a Claude Agent SDK session**

Two situations other than a waiting permission request (`permission_prompt`) make Claude Code run the `Notification` hook, the callback for system notifications, during a Claude Agent SDK session. When a mod calls `$.ui.notify`, the hook runs with the type `plugin_notification`. When a user-prompt elicitation flow is involved, the types are `elicitation_response` and `elicitation_complete`. The similarly named `elicitation_dialog` is not among them, since it comes from interactive UI that SDK sessions don't run.